A concert-ticketing company's developer has a scored test for her Claude-based refund-policy bot and a list of cost ideas. She plans to tackle whichever looks most fun, starting with model comparisons, and tidy the old prompt afterward.

An eval-driven cost-reduction search has a fixed order, and each step sits where it does because running it later corrupts or wastes the steps in between. Step 0 checks prompt-caching health, since a broken cache makes every cost measurement inaccurate. Step 1 audits the existing prompt and request configuration, because dated prompt content and legacy parameters corrupt later comparisons and can mis-rank models. Step 2 then searches model and effort as one surface.

Under her plan, the comparisons would run on a dated prompt and an unverified cache, so the results could not be kept. She reorders the work and re-verifies caching after each model or effort decision.